A Ruby developer who wants a typed object back from Claude, without writing a JSON schema by hand, can let the Anthropic Ruby SDK build the schema from a class. This uses JSON outputs, the structured outputs feature that sets the format of Claude's response. The SDK handles deriving and transforming the schema, and the result appears in `message.parsed_output`. The class must extend `Anthropic::BaseModel` and is passed as `output_config: { format: ContactInfo }`.

```ruby
class ContactInfo < Anthropic::BaseModel
  required :name, String
  required :email, String
  required :demo_requested, Anthropic::Boolean
end

client = Anthropic::Client.new
message = client.messages.create(
  model: Anthropic::Model::CLAUDE_OPUS_5_6,
  max_tokens: 1024,
  messages: [{ role: "user", content: "Extract: John Smith (john@example.com) asked for a demo." }],
  output_config: { format: ContactInfo }
)
contact = message.parsed_output
```